"Anthropic managed" and "Google managed" label two separate Google Cloud platforms for Claude. Claude Models on Google Cloud (Anthropic managed) is operated by Anthropic. Claude Models on Google Cloud (Google managed) is the name Anthropic's documentation uses for Claude on Google's Vertex AI. The Anthropic-managed platform follows the first-party Claude API for feature availability, apart from a list of exceptions that includes MCP tunnels, fast mode and self-hosted sandboxes. Vertex AI's availability does not describe it.